**I got a really useful answer from `/btw` in Claude Code and now I want to dig further, maybe have it actually go look at things. But there's nowhere to reply. What am I missing?**

The `/btw` overlay in the terminal gives one response per side question, with no follow-up turns. You have two ways forward.

To keep the thread going as questions and answers, ask another `/btw` question.

To continue with tools, press `f` once the answer appears. Claude Code starts a forked background subagent that inherits the parent conversation along with that question and answer, and the fork has full tool access. You aren't moved anywhere: you stay in the current session, and the fork appears in the panel below your prompt. The `f` key is available in local sessions only.